Four management tasks come up while an agent's scripts and tool calls remain open: messaging the agent, getting a report from it, ending work ahead of time, and reconnecting. A client can do all four in a Claude Managed Agents session with async tools. The feature has beta status, under the beta header `managed-agents-2026-04-01`. Doing any of these tasks presumes a session and a client that answers that session's tool calls.